**Which request carries `fallback-credit-2026-07-01`**

`fallback-credit-2026-07-01` belongs on the first request, the one that ends up refused, and not only on the retry. It is the header value for fallback credit, a beta feature of Claude Platform in which a refusal can include a token for a retry on a fallback model to redeem.

```text
anthropic-beta: fallback-credit-2026-07-01
```

When a refusal comes back with the token field missing altogether, sending this beta on the first request is the fix.